Suppose a conversation with Claude has been running at `high` effort and the next turn is a routine follow-up that only needs `low`. The Messages API can make that switch through a `role: "system"` entry in `messages` that carries `output_config.effort`. Before relying on it, check both the model and the platform, because the capability is in beta, works on select models only, and has a model list that varies from one platform to another. Its name is per-message effort.